A runbook for a comic-book translation studio has three steps for bringing its own encryption key to Claude Platform on AWS: register, validate, attach. The engineer writing it can't find the validate button, because there is none.

For a customer-managed encryption key (CMEK), which on this platform must be an AWS KMS key, validation happens implicitly during attachment. The call that attaches the key to a workspace performs an encrypt/decrypt round. A key policy problem, such as missing access for the `aws-external-anthropic.amazonaws.com` service principal, therefore surfaces at attach time and not at registration. A successful registration says nothing about the policy.

The runbook shrinks to two steps, with troubleshooting notes under "attach." Both steps can be done in the Claude Console or through the external key endpoints, which are authorized through IAM actions.